**NetworkPolicy is enforced, so why worry about ping?**

*Ten years on Kubernetes here. My plugin enforces policies, and our self-hosted Claude Managed Agents sandboxes use `gateway` egress. Surely ping is covered?*

Not with every plugin. Some let pings bypass network policies, and kube-router in k3s is one example. On such a cluster, code inside a sandbox can pack data into a ping and send it to any address. The `egress.mode` setting doesn't change this: `closed`, `gateway` and `publicInternet` are all exposed. Test it by pinging one sandbox pod from another. If the ping is answered, drop echo requests on each sandbox node with `iptables` and `ip6tables` rules that run again at every boot.